ICP Fit is the score that the `/apollo:prospect` skill of the Apollo plugin for Claude Code and Cowork gives each lead, showing how well it matches the ideal customer profile (ICP). Four criteria count: title, seniority, company size and industry. A lead is Strong when all four match, Good when 3 of 4 match, and Partial when 2 of 4 match.